# Decision guide: stop a Claude Code loop or leave it running

Before you step away from a `/loop` in Claude Code, decide whether it should continue, then match the action to the loop type. A self-paced loop is one started without an interval, where Claude chooses each wait. A fixed-interval loop was started with one, as in `/loop 5m`.

| Situation | Goal | Action |
| :- | :- | :- |
| Self-paced, ordinary session | Stop | Press `Esc` on an empty prompt while it waits, or `Ctrl+C` while Claude is idle |
| Self-paced, attached background session | Stop | Press `Esc` before you detach |
| Self-paced, attached background session | Leave it running | With Claude idle, press `Ctrl+C` twice on an empty prompt |
| Fixed-interval, or a task you asked Claude to schedule | Stop | Ask Claude to cancel it |

In an attached background session, `Ctrl+C` does not stop the loop. The double press detaches you, and the waiting iteration starts on schedule. Detaching this way without stopping the loop requires Claude Code v2.1.295 or later.

Stopping a self-paced loop displays `Pending wakeup cancelled`. Fixed-interval loops ignore both `Esc` and `Ctrl+C`, and one that is never cancelled ends 30 days after its start.

If you can't remember what is scheduled, ask in natural language and then cancel by description:

```text
what scheduled tasks do I have?
```

```text
cancel the deploy check job
```

You can also reference the underlying tools, `CronList` and `CronDelete`, directly in your request.